Gareth is coding on a train with patchy signal. Claude Code pauses and shows a line beginning:

```
Waiting for API response · will retry in
```

His habit has been to cancel and retype the prompt each time, which costs him his place.

The message is part of Claude Code's automatic retries. Claude Code calls the Claude API for model responses, and here it is saying that it is still waiting for a response and will try again on its own. A brief appearance needs no retyping from Gareth.

The exception is persistence. If the message keeps appearing, he should treat it as a network problem and move on to network troubleshooting rather than keep waiting. The same reading applies in the Claude Code CLI, the Desktop app and cloud sessions.